# How to deliver plugin marketplaces to Claude Desktop on 3P through MDM or a bootstrap server

A plugin marketplace is a `marketplace.json` catalog of Claude plugins. These steps add marketplaces to Claude Desktop on 3P when MDM or a bootstrap server supplies the configuration.

**1. Write one object per marketplace in the `allowedPluginMarketplaces` array.** This array has a GitHub marketplace and an HTTPS marketplace:

```json
[
  {
    "source": "github",
    "repo": "acme-corp/claude-plugins",
    "ref": "a1b2c3d4e5f6a7b8c9d0e1f2a3b4c5d6e7f8a9b0",
    "credentialKind": "userGit",
    "installationPreference": "auto_install"
  },
  {
    "source": "url",
    "url": "https://plugins.acme.example.com/claude/marketplace.json",
    "credentialKind": "inferenceCredential",
    "installationPreference": "available"
  }
]
```

**2. Give every entry a `source`.** The field is required. Use `"github"` together with `repo` in `owner/name` form, `"git"` for any other git host, or `"url"` when the marketplace is served over HTTPS. The `url` field carries either the HTTPS clone URL or the address of `marketplace.json`. Keep it free of credentials, query strings, and any `user@` in front of the host name.

**3. Say how Claude Desktop authenticates.** That is the job of `credentialKind`, whose values include `"userGit"`, `"inferenceCredential"`, and `"credentialHelper"`. If you pick `"credentialHelper"`, you must also add a `credentialHelper` field with the path of your helper. With any other `credentialKind`, that field isn't valid.

**4. Encode the array for the platform.** A macOS profile and the Windows registry both need the array encoded as a string.

**5. On Windows, check the registry hive.** Write the value to the hive that holds the rest of your configuration. The app ignores user policy when machine policy is present, so a marketplace list placed in user policy beside a machine policy configuration has no effect.